**Approving carefully, then letting edits through**

Sam, a site reliability engineer, likes tight control while Claude Code works on deployment scripts and a looser hand for routine cleanup. He changes his permission mode several times per session and wonders whether each change forces the long conversation to be processed again.

Switching between the Manual and accept edits permission modes keeps the prompt cache, the mechanism that lets the API reuse the unchanged start of each request. Sam can move between those two as often as the work calls for.

Plan mode needs more care in one configuration. With the `opusplan` model setting, entering or leaving plan mode can be a model switch, and a model switch triggers a slow, uncached turn. If Sam uses `opusplan`, he should expect that possible cost when he moves into or out of plan mode.